"I administer this account, so why can't I connect our checker?" asks a systems developer at a grocery delivery company. He holds the **Admin** role in claude.ai and has finished a service that approves or rejects prompts before Claude handles them.

The feature he needs is Inference hooks, which hold prompts and tool calls until an AI security server chosen by the organization returns an allow or deny verdict. Two conditions apply. The organization must be a Claude Enterprise organization, since no other kind has the feature. The person doing the configuration must also hold the `organization:manage` permission in claude.ai. Only the **Owner** and **Primary owner** roles carry that permission, and **Admin** does not. He can build and host the server himself, but an Owner or the Primary owner has to configure the connection.